The plugin-settings parsing reference in Anthropic's plugin-dev toolkit uses one `sed` command to extract the YAML frontmatter (the fields between the `---` markers) from a `.claude/plugin-name.local.md` file:

```bash
FILE=".claude/my-plugin.local.md"
FRONTMATTER=$(sed -n '/^---$/,/^---$/{ /^---$/d; p; }' "$FILE")
```

The command has three parts. `sed -n` suppresses automatic printing. The address `/^---$/,/^---$/` selects the range from the first `---` to the second. The block `{ /^---$/d; p; }` deletes the marker lines and prints everything else in that range.